**`claude_tag_categories[]` in the Claude Enterprise cost report**

`claude_tag_categories[]` filters `GET /v1/organizations/analytics/cost_report`, the Claude API's legacy cost report for Claude Enterprise plans (scope `read:analytics`), to usage of Claude Tag, which is Claude in Slack, in chosen spend categories. The five values are `dm`, `engaged`, `monitoring`, `proactive` and `scheduled`. Usage that has no category never matches the filter. To see a separate value for each category, use `group_by[]=claude_tag_category`.

```
GET /v1/organizations/analytics/cost_report?starting_at=2026-03-01T00:00:00Z&claude_tag_categories[]=scheduled
```